**Q: We use Claude Code through Bedrock, so I figured session recap doesn't apply to us. Yet I'm seeing recaps when I come back to a session. Why, and how do I turn them off?**

Session recap, which gives you context when you return to a session, was extended to setups like yours. Claude Code 2.1.110 (April 15, 2026) enabled it for users with telemetry disabled: those on Bedrock, Vertex or Foundry, and those who set `DISABLE_TELEMETRY`.

There are two ways to opt out. Change the option in `/config`, or set this environment variable:

```
CLAUDE_CODE_ENABLE_AWAY_SUMMARY=0
```